Ibrahim is setting up automation for a consultancy's codebase and has two needs: a fixed audit procedure that should run apart from the chat, and a reviewer persona that should know the firm's style rules. Claude Code skills and subagents combine in two directions, one for each.

For the audit, he writes a skill with `context: fork`. The system prompt comes from the agent type, the task is the `SKILL.md` content, and CLAUDE.md loads according to that agent's startup context.

For the reviewer, he defines a custom subagent with a `skills` field. Its own markdown body is the system prompt, its task is the delegation message Claude sends, and it also loads the preloaded skills plus CLAUDE.md, per the subagent's startup context. There the style-rule skills serve as reference material, whereas in the audit the skill itself is the task.